The Code tab in Claude Desktop received two improvements for third-party (3P) deployments in v19.56994.1 (2026-12-22). Claude briefly answers a message that the user sends while it is working, and each such message adds one model call. A session can also open in a window of its own, which has its own sidebar and split view.